**Q: I'm new to administering Claude Code. If my allowlist approves an MCP server by name, couldn't someone point a remote server at any URL and just give it that name?**

Yes, as long as the allowlist has no URL entries. When `allowedMcpServers` is set, Claude Code allows a remote server (HTTP or SSE) if it matches a `serverUrl` entry. A `serverName` match counts for remote servers only when the list contains zero `serverUrl` entries.

Adding a single `serverUrl` entry closes that gap:

```json
{
  "allowedMcpServers": [
    { "serverUrl": "https://mcp.example.com/*" }
  ]
}
```

From then on, every remote server that goes through the allowlist check has to match a URL pattern, and naming an unlisted server after an approved one doesn't get it through.